Recipes written by a meal-kit company's agent must list every ingredient with a weight, stay under eight steps, and give a total cooking time. An editor currently reads each draft, spots what is missing, and sends it back, sometimes three times over.

Outcomes in Claude Managed Agents fit this review loop. An outcome is a target result for a session, and it comes with a rubric, a set of criteria for judging the work. A separate grader uses the rubric to check the agent's work until the target is met, so the agent that wrote the recipe is not the one judging it. The company states the finished recipe as the target and turns the editor's three requirements into the rubric.